# How to page through Managed Agents sessions

List Sessions (`GET /v1/sessions`, part of the Managed Agents beta of the Claude API) delivers its results in pages. These steps walk through the list from the oldest session to the newest.

**1. Choose a direction.** Results are sorted by `created_at`. The `order` parameter accepts `asc` or `desc`, and without it the endpoint uses `desc`, which puts the newest sessions first. Oldest-first reading needs `order=asc`.

**2. Choose a page size.** `limit` caps how many results come back. The highest allowed value is 100.

**3. Fetch the first page.**

```bash
curl -G https://api.anthropic.com/v1/sessions \
    -d order=asc \
    -d limit=100 \
    -H 'anthropic-version: 2026-10-21' \
    -H 'anthropic-beta: managed-agents-2026-04-01' \
    -H "Authorization: Bearer $ANTHROPIC_API_KEY"
```

**4. Read the envelope.** The sessions are in `data`, an array of `BetaManagedAgentsSession` objects. Beside it sit two cursors, `next_page` and `prev_page`. On this first response `prev_page` is null.

**5. Move forward.** Copy the value of `next_page` into the `page` query parameter:

```bash
curl -G https://api.anthropic.com/v1/sessions \
    -d order=asc \
    -d limit=100 \
    --data-urlencode "page=$NEXT_PAGE" \
    -H 'anthropic-version: 2026-10-21' \
    -H 'anthropic-beta: managed-agents-2026-04-01' \
    -H "Authorization: Bearer $ANTHROPIC_API_KEY"
```

**6. Stop on null.** A null `next_page` means that there are no more results.

**7. Go back when needed.** Backward navigation uses the same `page` parameter, filled with the `prev_page` value of an earlier response.

Cursors look like `page_MjAyNS0wNS0xNFQwMDowMDowMFo=`. They are opaque, so a client takes them from a response and sends them as they are instead of building them or substituting a page number.